Six Bash patterns are named as allowed tools for the slash command that commits, pushes and opens a pull request in Anthropic's commit-commands plugin. Five concern git: `Bash(git checkout --branch:*)`, `Bash(git add:*)`, `Bash(git status:*)`, `Bash(git push:*)` and `Bash(git commit:*)`. The sixth, `Bash(gh pr create:*)`, concerns pull request creation. All six appear, separated by commas, on the `allowed-tools` line in the frontmatter of the file that defines `/commit-push-pr`.